To validate its Android integration guidance, the Zoom plugin for Claude relied partly on a local SDK package holding three kinds of content: the file `mobilertc.aar`, a set of sample apps, and dynamic sample modules. The plugin, which is partner-built and lives in anthropics/knowledge-work-plugins on GitHub, records this check in its Meeting SDK Android Guide. The package named there is `zoom-sdk-android-6.7.5.37500`.